Turning a hiring recommendation into next steps is the job of the final stretch of a sample report in the anthropics/claude-cookbooks repository. Action items are sorted by timing into "This Week", "Next Week" and "Within 30 Days". A quarter-by-quarter forecast of expected outcomes comes before them, and a list of key takeaways for leadership comes after. This sequence appears right after the decision framework in `hiring_decision.md`, the Claude Agent SDK chief of staff agent's sample output about the made-up company TechStart Inc.